# Model profile: building an agent on Claude Haiku 4.5

Claude Haiku 4.5 has one uncommon ability and one notable limit that matter for agent builders on the Claude API.

**The ability: context awareness.** Throughout a conversation, Claude Haiku 4.5 keeps count of the context window it has left, also called its token budget, and fits its tasks to that space. Claude Sonnet 4.5 is the only other model that does this. Claude Sonnet 4.5, however, is retired on Anthropic-operated platforms; on partner-operated platforms, the partner decides the retirement schedule.

**Working with that ability.** Claude might sometimes try to finish up as the context limit gets close. When the agent harness compacts context or allows saving to external files, as Claude Code does, state that in the prompt so Claude can behave accordingly. The memory tool complements context awareness when work crosses from one context window into the next.

**The limit: no adaptive thinking.** Adaptive thinking, requested with `thinking: {type: "adaptive"}`, needs no budget and lets Claude judge how much reasoning a request deserves. It reliably outperformed extended thinking in Anthropic's evaluations, yet Claude 4.5 and earlier models do not support it. On Claude Haiku 4.5, thinking means extended thinking, where the developer supplies the number: `thinking: {type: "enabled", budget_tokens: N}`. Keep that setting for as long as the agent stays on this model, and migrate to a more recent model to gain adaptive thinking.